Get Project Tags (`GET /v1/organizations/apps/projects/{claude_project_id}/tags`) in the Claude Admin API responds with `404` in two situations tied to its beta status. One is a request sent without the header `anthropic-beta: ce-project-tags-2026-10-09`. The other is a request from an organization that doesn't have access to project tags. The beta is limited to eligible Claude Enterprise organizations.